**`.claude/skills` in session Git repositories**

`.claude/skills` is the directory in a Git repository whose skills agents are told to follow in self-hosted Claude Managed Agents 0.20.0. For sessions with Git repositories, someone who can commit to that directory can therefore change the skills that an agent is told to follow. Check who can commit to those repositories before the maintenance window for your upgrade to 0.20.0.